**The "advisor will not activate" note in Claude Code**

The note `is less capable than the current main model ... so the advisor will not activate` appears in Claude Code when the advisor model you selected ranks below the main model of the session. Claude Code does not discard your choice. The advisor stays selected, but it isn't attached to the requests that the main model makes. With an Opus 4.8 advisor and a Sonnet 5.5 main model, the output looks like this:

```text
Advisor set to Opus 4.8
Note: Opus 4.8 is less capable than the current main model (Sonnet 5.5), so the advisor will not activate. Choose a more capable advisor, or switch to a smaller main model.
```